The keepers' channel at a zoo appears as "Claude: off" on the staff intranet, although Claude replies there daily. The intranet code treats an empty value as a no.

That empty value comes from a Claude Tag API read of stored values, which is the default. (The API is in beta and limited to Claude Enterprise organizations.) In such a read, `null` means only that this channel or workspace doesn't store the setting. It gives no information about whether Claude is on, because the value may come from the workspace, the organization's Slack defaults or the built-in default.

The intranet should add `include_inherited=true` to its `GET` request. The response then holds the values that apply after inheritance, and two settings are never `null`: `enabled`, which says whether Claude is on, and `guest_policy`, which says what Claude does while a Slack guest is in the channel.